# Troubleshooting: GitHub and network errors in Claude Code cloud sessions under the unified HIPAA configuration

These entries apply to Claude Enterprise organizations that have the unified HIPAA configuration applied. The limits hold even after an Owner has turned cloud sessions on.

**`claude --cloud` won't upload my local repository.**
Uploading a local repository is off. Start the session from GitHub instead:

1. Connect GitHub if you haven't yet. This needs an Owner to turn GitHub on, because applying the unified configuration turns the built-in integration off at **Organization settings > Connectors**.
2. Have the Claude GitHub App installed on the repository.
3. Push the branch.

**`/web-setup` isn't available.**
Quick setup is off under this configuration. Connect GitHub in the browser instead.

**The session's push to github.com was refused.**
Check two causes. The first is that the repository is public, which is enough for a refusal. The second is that no Claude GitHub App installation that your organization linked under **Git providers** covers the repository. To link a GitHub organization, someone who is an owner of it makes the link at **Organization settings > Git providers** while GitHub is on under **Connectors**, and the app needs access to each repository that sessions push to.

**The session can't reach a domain, such as a package registry.**
An Owner sets which domains cloud sessions can reach. Ask an Owner to allow the domain and supply its exact name. A wildcard entry won't help, since cloud sessions skip wildcards. They also skip internal names, such as names ending in `.internal` or `.local`.

GitHub and network access can both open an outbound path from cloud sessions, and your Business Associate Agreement (BAA) with Anthropic doesn't cover data that leaves through them.